# Troubleshooting: Moving to the Merged Cowork and Chat Experience in Claude

These entries cover the new Claude experience, which merges Claude Cowork and chat into a single entry point with no mode to choose.

**Symptom: The message box still offers "Chat" and "Cowork."**
On a Pro, Max, or Ultra plan, this means the account has not received the new experience yet. The rollout happens in stages, and there is nothing for the user to enable. Until the change arrives, keep using chat and Cowork as before.

**Symptom: A colleague on the same plan has it, and I don't.**
This is expected, because accounts on one plan move over at different times. Pro, Max, and Ultra plans get it on web, desktop, and mobile. On Team and Enterprise plans, it is available only where Chat and Cowork unified is turned on.

**Symptom: I want the two separate options back.**
On Pro, Max, and Ultra plans, an account that has the new experience cannot return to separate "Chat" and "Cowork" options.

**Symptom: I can't find my old Cowork tasks.**
Look in Recents, which now lists Cowork tasks together with chats. The tasks open as they did before, so they can be continued. Chats, projects, settings, connectors, skills, artifacts, and files carry over as well, and neither the model picker nor the "Code" tab has moved.

**Symptom: An old task opens, but only as read-only (Enterprise).**
On Enterprise plans, a task that ran on your computer requires Cowork to be on for both your role and your organization. When an admin turns Cowork off at either level, those tasks open read-only.